The retail README of Anthropic's anthropics/commerce-agents repository describes how the storefront should handle a group shopping plan with a budget cap. A good answer sizes the plan to the group, totals it, says when the sum exceeds the budget, and names what to drop or share to get under it. Its test prompt has two couples going car camping with no gear and a $600 limit for the whole list.